**I've signed plenty of AWS requests with SigV4 before. Which service name goes in the signature when I create a Claude Managed Agents session on Claude Platform on AWS?**

Use `aws-external-anthropic`. That is the SigV4 service name for the beta Create Session call, POST `/v1/sessions`, on Claude Platform on AWS. In curl it is the last segment of the provider string, after the region:

```bash
--aws-sigv4 "aws:amz:$AWS_REGION:aws-external-anthropic" \
--user "$AWS_ACCESS_KEY_ID:$AWS_SECRET_ACCESS_KEY"
```

The same text begins the hostname, `aws-external-anthropic.$AWS_REGION.api.aws`, which makes it easy to remember. Both the hostname and the provider string use the same `$AWS_REGION` variable in Anthropic's example, and the signature replaces the Anthropic API key that you would send to `https://api.anthropic.com`.